**We save Claude compaction blocks to our database and rebuild them on load. Our schema has no column for `tool_changes`. Will the API complain?**

It won't, and that makes the gap easy to miss. The Claude API accepts a compaction block that lacks `tool_changes`, but it then applies no tool changes. That field holds the changes made by mid-conversation `role: "system"` messages that were summarized, and it's recorded when the compaction request carries the `inline-tools-2026-09-15` beta header.

Store the block whole and send it back unmodified, with that header, and the API applies the recorded changes on each request that includes the block. For blocks already saved without the field, state the tool changes again in a `role: "system"` message directly after your next `user` message. Compaction is in beta (`compact-2026-09-04`).